# Decision guide: which Voyage option fits the job?

Anthropic partners with Voyage AI for text embeddings, which are vectors that let a program compare texts by distance. The questions below follow the descriptions in the Claude Cookbooks embeddings guide.

**Is the material general text from various domains?** Start with `voyage-2`. The guide calls it Voyage's latest base, or generalist, model and credits it with the best retrieval quality, state-of-the-art performance across domains and high efficiency.

**Is the material source code?** Consider `voyage-code-2`, which is optimized for code retrieval. The guide puts its advantage at 17% over alternatives and adds that it is state of the art on general-purpose corpora as well.

**Are the inputs long?** `voyage-code-2` offers 4x the context length of `voyage-2`, which makes it more flexible to use.

**Does latency matter?** Weigh the longer context of `voyage-code-2` against its slightly higher latency compared with `voyage-2`.

**Should the embeddings be fitted to one company's data?** Voyage can fine-tune embeddings for a company. The guide directs such requests, and requests for trial access, to contact@voyageai.com.

**Is the goal a RAG system with a vector database?** The embeddings guide itself only shows a brief search over six documents. For detailed coverage of RAG with embeddings, including vector databases, it refers readers to the RAG cookbook notebook at `third_party/Pinecone/rag_using_pinecone.ipynb`.